A manufacturer's platform team is adding search by meaning to its library of maintenance manuals. Their infrastructure runs on AWS and they usually obtain third-party software through AWS Marketplace, so they ask whether the model that turns manual text into vectors can come from there too.

It can. Those vectors are embeddings, numerical representations of text that measure semantic similarity. Anthropic does not supply an embedding model, and one provider is Voyage AI by MongoDB. Besides the Atlas Embedding and Reranking API, Voyage AI models are available on AWS Marketplace, where they appear under MongoDB's seller profile:

```text
https://aws.amazon.com/marketplace/seller-profile?id=c9032c7b-70dd-459f-834f-c1e23cf3d092
```

For the deployment steps, the team follows "Deploy Voyage AI models using AWS Marketplace" in the MongoDB documentation, at `https://www.mongodb.com/docs/voyageai/management/aws-marketplace/`.